**Configuring an unmanaged device for Claude Desktop third-party inference**

A user whose computer has no MDM can still receive a prepared third-party inference configuration for Claude Desktop. The administrator sends a file made with the **JSON config** export, guarding it like the API key itself because the key is readable in it as plain text. The user loads the file in the in-app configuration window, and finishes by clicking **Apply Changes** followed by **Relaunch now**. Loading begins in the configuration picker at the window's top right, with the entry named **Import configuration…**.